Oleg, a DevOps engineer, is about to let Claude Code work on an unfamiliar repository. A teammate suggests switching on "the walled-off mode" first, but doesn't say where it lives. Oleg opens the dialog for allow, ask, and deny rules and finds that it isn't what the teammate meant.

The feature is sandbox mode, and Claude Code switches it with the `/sandbox` command, typed at the start of a message inside the session.

```
/sandbox
```

The command is a toggle, so it is also how he switches the mode off again. It is separate from `/permissions`, the command Oleg tried first, which manages tool permission rules. One limit applies: `/sandbox` is available on supported platforms only, so he can't assume that every machine his team uses offers it.